# Code review: a triage listener for the email-agent demo

The handler below is a TypeScript listener, a script run on an email event, for the email-agent demo in Anthropic's claude-agent-sdk-demos repository.

```typescript
export async function handler(email: Email, context: ListenerContext): Promise<void> {
  const result = await context.callAgent<{ urgent: boolean }>({
    prompt: `Is this email urgent? ${email.subject}`,
    schema: {
      type: "object",
      properties: { urgent: { type: "boolean" } },
      required: ["urgent"]
    }
  });
  if (!result.urgent) return;
  await context.addLabel(email.messageId, "urgent");
  await context.notify(`Urgent: ${email.subject}`);
}
```

**No `model` is set.** `callAgent` falls back to `haiku`. The demo targets older Claude models dated 2024 and 2025, so that means `claude-3-5-haiku-20241022`. Passing `model: "sonnet"` selects `claude-sonnet-4-20250514`, and `model: "opus"` selects `claude-opus-4-20250514`.

**The prompt holds only the subject.** `callAgent` sends `options.prompt` as the single user message through `anthropic.messages.create`, with `max_tokens: 4096`. To have the body considered, add `email.body` to the prompt. The `@anthropic-ai/sdk` client is created with `apiKey: process.env.ANTHROPIC_API_KEY`, so confirm that the variable is set.

**The priority is probably wrong.** With no options, `notify` reports `"normal"`. An urgent alert should pass `{ priority: "high" }`. The notification callback gets that value along with `type: "listener_notification"`, `listenerId`, `listenerName`, `message` and an ISO-format `timestamp`.

**The label call is correct.** `addLabel(emailId, label)` takes the email ID first and forwards to `addLabel` on the injected EmailAPI instance. The context's other email methods forward the same way: `removeLabel(emailId, label)`, `archiveEmail`, `starEmail`, `unstarEmail`, `markAsRead` and `markAsUnread`. Together with `notify` and `callAgent`, they make up the `ListenerContext`.